`restaurant-a.com/.well-known/ai-catalog.json` is the AI Catalog address in an example from SEP-2127, a Model Context Protocol (MCP) proposal created on 2026-01-21. An AI Catalog handles domain-level discovery of AI artifacts. Restaurant A uses a reservations SaaS for MCP-powered bookings and a jobs SaaS for MCP-powered job listings, and its catalog advertises the two relevant MCP Server Cards, which are documents holding connection details. Each SaaS platform exposes one Server Card per entity it hosts.